`@JsonClassDescription` and `@JsonPropertyDescription` are Jackson annotations from `com.fasterxml.jackson.annotation` that the Claude Java SDK reads when deriving a structured outputs JSON schema from Java classes. The first adds a description to a class. The second adds a description to a field or getter method.

```java
import com.fasterxml.jackson.annotation.JsonClassDescription;
import com.fasterxml.jackson.annotation.JsonPropertyDescription;

@JsonClassDescription("The details of one published book")
static class Book {

    public String title;

    @JsonPropertyDescription("The year in which the book was first published.")
    public int publicationYear;
}
```